**`replacesBuiltinTools` in `managedMcpServers`**

`replacesBuiltinTools` is a setting for a local or remote MCP server entry in Claude Desktop's `managedMcpServers` key. It makes web fetch get every page through a tool of that server, and the server decides what it reaches. Only one server should have the setting, because web fetch turns off otherwise. The setting was added to the configuration reference in v18.19841.1 (2026-12-01), but it works in versions from 6.28899.6. In 6.28899.2 its sole effect is to turn web fetch off.